**Three places for policy, and which one wins**

Gareth looks after Windows and Mac machines at a rail operator. Claude Code policy exists in a file on disk, in operating system policy, and on the company's Claude apps gateway, the self-hosted service developers sign in to with SSO. He has to choose where `parentSettingsBehavior` goes. Set to `"merge"`, this key makes Claude Code accept settings passed by an app such as Claude Desktop, and it is read only from the selected source.

The ranking runs from highest to lowest:

1. The gateway's own remote managed settings
2. A managed-preferences plist on macOS or an HKLM policy on Windows
3. The `managed-settings.json` file

Since the gateway's settings outrank both client-side kinds, Gareth also sets `parentSettingsBehavior` in the gateway policy's `cli` or `code` block for machines that sign in to the gateway.